**I haven't upgraded Claude Code in months and have never touched `ant`. Is the agent's ID enough to run the Managed Agents security check?**

Not yet; two things come first. `/claude-api managed-agents-secure`, a subcommand of the `claude-api` skill bundled with Claude Code, reads your agent through the `ant` CLI, so set up that CLI for the workspace the agent belongs to. The CLI quickstart shows how. The subcommand also needs a current version of Claude Code, which you get with:

```bash
claude update
```

With both in place, run the subcommand followed by the agent's ID. It compares the agent's settings with the security guide for Claude Managed Agents (beta) and changes nothing.